# Research Only Mode and Full Protocol Mode compared

The clinical-trial-protocol-skill, published in Anthropic's anthropics/healthcare GitHub repository, turns an intervention idea into either a research summary or a draft clinical trial protocol. The intervention may be a medical device or a drug. The two modes share their opening steps and differ in where they stop.

| Step | Name | What it does | Research Only | Full Protocol |
|---|---|---|---|---|
| 0 | Initialize Intervention | Collects device or drug information | Yes | Yes |
| 1 | Research Similar Protocols | Finds similar trials, FDA guidance and published protocols | Yes | Yes |
| 2 | Protocol Foundation | Generates sections 1-6 (foundation, design, population) | No | Yes |
| 3 | Protocol Intervention | Generates sections 7-8 (intervention details) | No | Yes |
| 4 | Protocol Operations | Generates sections 9-12 (assessments, statistics, operations) | No | Yes |
| 5 | Generate Protocol | Creates a professional file ready for stakeholder review | No | Yes |

Research Only Mode therefore runs Steps 0-1, and its deliverable is a comprehensive research summary formatted as a .md artifact. Full Protocol Mode runs Steps 0-5, writing twelve protocol sections across three steps before producing the final file.

A file that is ready for stakeholder review is still a preliminary document. According to the skill's README, generated protocols are not an official determination or approval by the FDA or an IRB (institutional review board). The README also says that they cannot stand in for review by a professional biostatistician, for FDA Pre-Submission meetings or for legal review.